**`provisionUserWithMeeting` in the Zoom plugin**

`provisionUserWithMeeting` is the complete chained example in the Zoom plugin's user-and-meeting use case, in Anthropic's knowledge-work-plugins repository. It first gets an access token, then creates a Licensed (type 2) Zoom user with the `autoCreate` action so that activation is immediate. Polling happens only when the status is not `active`, and the meeting is created last. The example demonstrates chaining the zoom-rest-api skill, once for users and once for meetings. Its user steps, without logging, are:

```javascript
const user = await createUserAutoActivate({
  email: userInfo.email,
  firstName: userInfo.firstName,
  lastName: userInfo.lastName,
  type: 2  // Licensed user
}, accessToken);

if (user.status !== 'active') {
  await waitForUserActivation(user.id, accessToken);
}
```